**Q: A colleague told me Claude for Microsoft 365 works in Outlook and Word too, not only Excel and PowerPoint. True?**

Your colleague is correct. Claude for Microsoft 365 runs inside four apps: Excel, PowerPoint, Word, and Outlook. Across them it can read formulas, build and update models, edit slides, write memos, and send briefs, and the user does not need to leave those apps to do any of it. Anthropic illustrates this with a finance sequence: build and refine a model in Excel, turn it into a deck in PowerPoint, write up the memo in Word, and send a morning brief in Outlook.